"We scoped the review" and "we hid the problem" can describe the same narrowed gap analysis, and what separates them is whether the exclusion was flagged. Without disclosure, a compliance document resting on a reduced scope looks like concealment in discovery. This is the reasoning Anthropic's claude-for-legal repository gives for having Claude flag every user-requested exclusion in policy-diff, the regulatory-legal plugin's skill for comparing a regulatory change with an indexed policy library.